# Briefing: questions about the code-modernization progress pane

**Does the code-modernization plugin need the pane to work?**
No. The live progress pane rests on Claude Code's function hooks, which are in early access and switched off unless someone enables them. Without the flag, the plugin's commands, agents and workflows act just as they would with it, and the pane simply never loads.

**How is it enabled?**
Claude Code is launched with an environment flag set:

```sh
CLAUDE_CODE_ENABLE_FUNCTION_HOOKS=1 claude
```

**Is the progress it reports a model's estimate?**
It is not. Each item comes from files the plugin's commands have written under `analysis/<system>/` and `modernized/<system>/`, or from the legacy code. Nothing is inferred by a model, so a fact absent from disk appears in the pane as missing.

**What does someone watching it see?**
The top names the system and the way it is being modernized. Below that come the completed steps, then what the code is made of and how much of it is done. The map follows, then the phases of the plan and the modules built so far. Near the bottom sit the **Next** command and its buttons, followed by whatever needs attention. The last block, **Session**, reports what Claude is doing at that moment.